# Pre-launch checklist for tool settings in Claude Managed Agents (PHP SDK)

Run through these checks before an agent goes into use. They concern the agent toolset, the entry in an agent's `tools` array passed to `$client->beta->agents->create(...)`. The code assumes PHP SDK 1.0.0 or later, since older versions need a `type:` argument on most `::with()` calls.

**1. Each setting is at the right level.** `BetaManagedAgentsAgentToolset20260401Params::with()` accepts `defaultConfig` for toolset-wide defaults, such as the permission policy, and `configs` for settings of individual tools. Import the classes from `Anthropic\Beta\Agents`.

**2. The job description justifies any web access.** `web_fetch` and `web_search` get `enabled` set to true only when the job as described needs the web. An agent meant to "help with whatever comes up" is general-purpose, so both tools stay off and the user is told how to switch them on.

**3. Tools that should be off are listed as off.** Each web tool has its own config class:

```php
BetaManagedAgentsAgentToolset20260401Params::with(
    defaultConfig: BetaManagedAgentsAgentToolsetDefaultConfigParams::with(
        permissionPolicy: BetaManagedAgentsAutoPolicy::with(),
    ),
    configs: [
        BetaManagedAgentsWebFetchToolConfigParams::with(enabled: false),
        BetaManagedAgentsWebSearchToolConfigParams::with(enabled: false),
    ],
)
```

**4. Something answers paused calls.** The `auto` permission policy shown above lets a tool call pause until it is approved or refused. The reply comes from the application's loop over the session's event stream, so that loop must exist.

**5. The unattended answer is `deny`.** If no person is watching the run, the loop refuses the paused call.

**6. No blanket approval exists.** Search the loop for a branch that replies `allow` to every paused call, and remove it. An application should never do that.